**Which models depend on which gateway behavior in Claude Desktop on 3P**

The models an organization offers through third-party (3P) Claude Desktop decide where certain LLM gateway gaps show up. Messages on newer models, Claude Sonnet 5.5 among them, depend on the gateway accepting the per-turn control header value. Any model that has been marked as supporting 1M tokens relies on acceptance of the 1M context header value. For models with preserved thinking, which link thinking blocks to earlier request content, the matching requirement is that the gateway forwards request content unchanged.